Claude Tag is Anthropic's agent for team channels. In Slack, it reads the whole thread and posts its work back into that thread, where the team can see the work and steer it. The software startup Firecrawl uses Claude Tag by tagging Claude into the Slack threads where the company's work already happens, according to Anthropic's Firecrawl case study.